Not every user message UUID in a Claude Agent SDK response stream can be used to restore files. Some user messages carry tool results, and although each of those has a UUID, it marks no restore point. The UUIDs worth storing belong to the prompts your app sends to begin a turn. In file checkpointing, each such turn-starting prompt is a checkpoint, and its `message.uuid` value identifies the state to rewind to.